The memory tool is available on AWS through three routes: Amazon Bedrock, Amazon Bedrock (bedrock-runtime) and Claude Platform on AWS. On each route it is used through the Messages API, works with all models and has stable status. The tool lets Claude keep information in memory files that last between sessions, with the developer's application running the file operations that Claude requests.